Halfway through a literature survey, a librarian named Rosalind has to shut down the container that runs her research agent. She worries that tomorrow it will have forgotten what they discussed. She is using the Tier 1 hybrid setup from Anthropic's claude-cookbooks repository, in which the agent runs behind a local server started with Docker Compose.

Her conversation is kept. In this setup the host folder `./sessions` is mounted at `/data` in the container, so the contents of `/data` persist after the container stops. The next morning she restarts the service from `claude_agent_sdk/hosting/docker/`:

```bash
docker compose up
```

She then posts a follow-up message to the session ID she used before, such as `demo-1`. The research agent still has its conversation context, because `./sessions` persisted `/data` across the restart.